Two complaints keep reaching Yuki, who looks after her data team's Claude Code tooling: some people type a shortcut and nothing by that name turns up, and others are refused access when it runs. She wants written answers she can stop repeating.

Both cases appear under Troubleshooting in the README template of the command-development skill, which belongs to the plugin-dev plugin. Each is written as an issue with a solution:

```markdown
### Issue: Command not found

**Solution:** Ensure plugin is installed and enabled.

### Issue: Permission denied

**Solution:** Check file permissions and allowed-tools setting.
```

For a missing slash command, the advice is to confirm two things about the plugin that contains it: that it is installed and that it is enabled. For a permission error, the advice is to look at file permissions and at `allowed-tools`, a field in the command's YAML frontmatter. Yuki copies both entries into her command's README.